**Worked example: one invoice summary, from a Chrome tab to a Claude app**

Consider an employee on a Claude Team plan who wants an invoice summarized while working in Chrome. Team was one of three plans, with Ultra and Max, on which the new Claude in Chrome side panel was available when Anthropic announced it. At that time the panel was still rolling out to Pro.

1. The employee opens the Claude in Chrome side panel. Since Anthropic's change, that panel is a Claude Cowork session.
2. In the panel, the employee asks Claude to begin summarizing the invoice, and then stops before the task is complete.
3. The conversation is saved to the employee's history, because work done in the side panel is recorded there.
4. Later, the employee picks the task up and finishes it in a Claude app. The desktop, web, and mobile apps are all places where a task started in a tab can be completed.

The example changes at the first step if the employee's company is on an Enterprise plan. Enterprise plans begin with Claude in Chrome switched off, so an admin would first have to enable it. That admin can also confine Claude in Chrome to a set of approved domains.